A stronger model at low effort can be cheaper than a weaker model working at high effort, which is why Anthropic recommends testing that combination. Its example cut cost to a third with matching performance on CursorBench 3.2. Part of the saving came from doing less work per task, and part from prompt-cache reads priced at $0.25 per million tokens against $1.00 for the older model. With the older model's prices applied, the saving would still have been about 40%. The comparison was Claude Fable 5.1 at low effort against Fable 5 at high effort.